**`title` on a Claude document block**

The `title` field assigns a name to a document that is sent to Claude in a document block. That name then appears in the citations Claude returns, which are the references showing where in the provided documents it found its information. A Python example for Claude on Google Cloud's Vertex AI:

```python
"title": "earth.pdf",
"citations": { "enabled": True }
```

Citations to this document carry the name `earth.pdf`.